After switching on "Allow members to export their own data" for his bakery chain's Claude organization, Henrik wanted to test it. He opened Settings > Privacy and saw no export button, although his store managers reported that theirs had appeared.

The setting is working. It lets members export their own chats from Claude on the web or Claude Desktop, but Henrik is the Primary Owner, and Primary Owners don't see the personal "Export data" button even when the setting is on. That role exports the whole organization's data, an option open to Primary Owners of Team and Enterprise plans. Henrik clicks his initials in the lower left corner, selects "Organization settings," opens "Data and privacy," and clicks "Export Data." The download link, covering the organization's conversation data and user data, arrives by email.